A general manager reviewing a large bid wants to see every rate, hour and past job behind it. He also notices a note saying that another customer is priced under a different rule, and asks where that note belongs.

Both belong on the internal cost sheet produced by the quote-build skill in Anthropic's Claude for Manufacturing plugin. The sheet holds:

- the cost buildup with every source
- each rate's value against its origin: `MFG_LABOR_RATE`, *plant profile, confirmed by <name> on <date>*, or *plant profile, placeholder*
- hours per operation with rung, path, cutting data basis, setup and run, range, variance and drivers
- the comparables, the margin line and the figures block

Showing rates against their origin is what makes the basis defensible. An assumption that reveals pricing policy, such as which margin rule applies to which customer, is internal and must never sit inside the customer quote.